# Design note: reading connector requesters across linked organizations

**Goal.** A parent organization wants to see which members of each child organization have asked for a particular directory connector. The tool calls the Claude API's List Connector Request Requesters endpoint, `GET /v1/organizations/connector_requests/{directory_connector_id}/requesters`, once per child. The endpoint is in the beta Connectors API, which serves only Claude Enterprise organizations, not Claude Platform (Claude Console) organizations or those with HIPAA readiness enabled.

**Credential options.** The endpoint accepts three scopes:

- `read:connectors` on an Admin API key
- `read:org_audit` on an Admin API key
- `read:compliance_org_data` on a Compliance Access Key, and only while the Compliance API is enabled

**Choice.** Reading a child organization requires a `read:org_audit` or `read:compliance_org_data` key that was created for all of the parent's linked organizations. Such a key selects the child through the `organization_id` query parameter, in place of the organization that the key was created in. Every other key is confined to its own organization: it may pass its own ID, and another organization's ID returns `404`. The tool therefore uses a `read:org_audit` key created for all linked organizations.

**Parameter rules.** `organization_id` takes the child's UUID or its `org_`-prefixed ID, and a value in any other form returns 400. The tool sends the parameter on each call, which is mandatory for a key that has no organization of its own.

**Handling 404.** The tool records a `404` for a child and moves to the next one. That status can mean that the organization is not a child of the key's parent, that the Connectors API is unavailable there, or that no current member asked for the connector. It also appears when the header `anthropic-beta: ce-connectors-2026-09-16` is absent, so the tool sets that header on every request.